**`agent.tool_use` events for the `write` tool in Claude Managed Agents**

An `agent.tool_use` event named `write` records a file that a Claude Managed Agents agent (beta) wrote, with the path in `ev.input["file_path"]` and the text in `ev.input["content"]`. Listing the session's events with the Python SDK recovers the file. Overwriting the variable on each match keeps the last write, which matters if the agent revised the file. `client` is `anthropic.Anthropic()` and `session` is the session object.

```python
BETAS = ["managed-agents-2026-04-01"]
design = ""
for ev in client.beta.sessions.events.list(session.id, limit=1000, betas=BETAS):
    if (
        ev.type == "agent.tool_use"
        and ev.name == "write"
        and ev.input.get("file_path", "").endswith("design.md")
    ):
        design = ev.input["content"]
```